**Q: I get tired of approving every step. What are my options for fewer prompts in Claude Code and Cowork now that our Enterprise org has the HIPAA configuration?**

Two of the three reduced-approval modes remain usable under the HIPAA configuration, the setting that brings sessions on your own computer under the Business Associate Agreement (BAA):

- **Bypass permissions mode** in the Claude Code terminal and the Code tab of Claude Desktop is available unless managed settings turn it off. It is covered.
- **"Automatically approve" mode** in Cowork is off until an Owner turns it on in **Organization settings > Capabilities**. It is covered too.
- **"Skip all approvals" mode** in Cowork is not available, and no setting enables it.

Covered means only that the BAA applies. Whether to allow a mode such as bypass permissions is your organization's decision.